**Q: When the service is busy I get 529 errors in Claude Code, and I'd like it to be able to wait longer between tries. Is there a knob for that?**

A 529 is an "overloaded" response, and Claude Code retries such a request using backoff, meaning it waits before trying again, up to a maximum delay. Version 2.1.296, dated October 9, 2026, added an environment variable for that ceiling: `CLAUDE_CODE_OVERLOADED_RETRY_MAX_DELAY_MS`. Use it to set a longer maximum delay for the backoff. It was introduced specifically for retries of overloaded (529) requests, and it governs the upper limit on the wait between those attempts.